**Customer eligibility rules and product-specific rules in EFS onboarding**

The customer eligibility rules of Enterprise Frontier Safeguards (EFS) are what a platform follows when its end customer serves Claude to customers of their own. A different set of rules, written for a particular kind of product, applies when the people who use the platform's product can't prompt the model. Both are special cases that change onboarding for platforms offering EFS, a beta feature, on Claude Models on Google Cloud (Google managed).